**Q: Safe to drop every result whose origin kind is `task-notification`? I only want replies to my prompts. TypeScript Agent SDK.**

Reading `kind` on a result's `origin` is the right first step: it separates results that answer your prompt from follow-up turns the SDK injected, and you should check it before you route or suppress anything.

```typescript
if (message.type === "result" && message.origin?.kind === "task-notification") {
  // injected follow-up, or one of your own scheduled runs
}
```

Dropping all of them can be a mistake, though. When your application declares scheduled runs, the results of those runs carry `kind: "task-notification"` as well, and a filter based only on `kind` would discard them.